**For a clean-team matter in the employment-legal plugin, where do I document who has access and whether it can be read alongside other matters?**

Put it in the "Notes on confidentiality" section of that matter's `matter.md`. The template comes from the matter-workspace skill of the employment-legal plugin in Anthropic's claude-for-legal repository, which gives every matter one of three confidentiality levels: standard, heightened or clean-team. For a heightened or clean-team matter, the notes section records three things: why the matter has that level, who may see the matter files, and whether cross-matter context is permissible even if it is globally on. Cross-matter context refers to the `Cross-matter context:` flag in the practice-level CLAUDE.md, which governs whether a skill may read across matter folders.